Sometimes a Model Context Protocol (MCP) server cannot deliver a resource until it has more input. Version 2026-07-28 handles this through multi round-trip requests: the client sends `resources/read` again with `inputResponses` added to the parameters, along with `requestState` whenever the server supplied one. The reply that signals the need for input, and which servers are allowed (MAY) to send in place of the contents, is called `InputRequiredResult`.